**My leadership wants a short attribution summary. What would the Attribution PPC & Organic - Automations.app plugin lead with?**

It leads with business outcomes. The skill for this job is `attribution-executive-readout`, which the plugin's Claude marketplace listing recommends when an attribution executive summary is the primary task. The skill first describes what changed in independently deduplicated business outcomes. Source-attributed credit, meaning the credit assigned to acquisition sources, is shown separately from those outcomes. Readers therefore see the change in outcomes first, with attribution credit presented on its own. `attribution-executive-readout` is one of 16 read-only skills in Attribution PPC & Organic - Automations.app.